**What goes in the version slot of a Claude Skills API URL these days? I remember building paths with a long timestamp-looking number.**

That number was an epoch-microsecond string, and it's how versions are identified in URLs when you send the `skills-2025-10-02` beta header. Without the header, the URL takes a version ID, which begins with `skver_`, for example `skver_01AbCdEfGhIjKlMnOpQrStUv`.

One older form carries over: IDs with the `skill_version_` prefix that you captured under the beta are accepted as input. For the epoch-microsecond values you stored, the migration step is to save the version's `id` in their place, or to use `latest`.